**`"state": "enabled"` in an endpoint update**

`"state": "enabled"` turns an organization webhook endpoint (Claude API, beta) back on. It works whether you disabled the endpoint yourself or Anthropic disabled it automatically. Send it as an Admin API update request:

```
POST /v1/organizations/webhooks/{webhook_endpoint_id}
anthropic-beta: webhooks-2026-10-07

{"state": "enabled"}
```

Events skipped while the endpoint was disabled aren't sent later, so catch up on missed events once it is on again.